**Empty cells in a Claude Academy spreadsheet**

A spreadsheet built from Admin API enrollment records for Claude Academy can have blanks in several columns, each with its own meaning. A member lacking a verified email address leaves `actor.email_address` as `null`. A course not offered to your organization has no English title to show, so `course_title` is `null`. A member without the course's badge has `null` in `badge_issued_at`. Apart from these three, a completed course with an unknown finish date has `null` in `status.completed_at`.